OTEL, short for OpenTelemetry, is the logging route for Cowork and Claude Code that streams per-event telemetry to infrastructure you run while activity is occurring. Anthropic's Compliance API overlaps with it but works after the fact, retrieving per-session transcripts that Anthropic retained. Although OTEL can capture prompts and responses too, Anthropic recommends the Compliance API for retrieving the content of Cowork and Claude Code sessions. The two data sets can be joined on their shared organization and user identifiers.